**Why `stdio` and `http` should follow one stateless model in MCP**

A developer who learns how the Model Context Protocol (MCP) behaves over `stdio` should be able to apply the same core semantics over `http`. That shared model also eases the work of writing libraries and tools that do not depend on a particular transport, and it keeps the protocol from splitting into divergent variants. This goal, called transport consistency, comes from the Final Standards Track proposal SEP-2575, "Make MCP Stateless" (created 2025-06-18), which applies stateless principles across all transports. Later protocol changes are not reflected in that SEP, so implementers should take binding rules from the current specification.